Claude Code keeps refusing to open files in a neighboring folder, and Amara, a QA engineer, is puzzled. She had once restricted outside reads, and this morning she changed the value to `false` in her user settings. Nothing changed in the session she had open.

The setting involved is `permissions.blockReadsOutsideWorkingDirectories`, available in Claude Code v2.1.257 or later, which makes Claude's file tools refuse reads outside the working directories. Writing `false` counts as unset, and a `true` in any other settings file keeps the block in force.

Lifting it takes two steps. First, Amara removes the key from every settings file that sets it; it may appear in the user file `~/.claude/settings.json`, the project file `.claude/settings.json`, the local file `.claude/settings.local.json` or managed settings. Second, she restarts each running session.